**The three-part condition for compacting**

The `if` statement that starts keep-tail compaction in Anthropic's Python example (Claude API beta, header `compact-2026-09-04`) combines three checks:

```python
conversation_tokens = response.usage.input_tokens + response.usage.output_tokens
if conversation_tokens > COMPACT_AT_TOKENS and KEEP_TURNS < turn < len(QUESTIONS):
```

The conversation must be larger than the threshold `COMPACT_AT_TOKENS`. The current turn number must exceed `KEEP_TURNS`, the count of turns kept verbatim, so some older messages exist to summarize. It must also be below `len(QUESTIONS)`, which excludes the final turn of the scripted question list. Output tokens count because the next request resends the reply.